**Is there anything from Anthropic on working out what Claude Code costs us on Google Cloud, and whether it pays off?**

Yes. "How to control costs and show ROI for Claude Code on Google Cloud" is an on-demand technical webinar on claude.com, aimed at teams that run Claude Code at scale. ROI here means return on investment. The webinar starts from two questions that such teams eventually get asked: what Claude Code is costing them, and whether the results are worth the investment. It sets out to show viewers how to answer both, so it deals with the spending side and the value side in one session.